Configuring Claude Gateway for Google Cloud (GCP) with an Agent Platform upstream and Google Workspace as the identity provider, or IdP, can start from a ready-made template. Agent Platform is the service formerly known as Vertex AI. The GCP-shaped template is called `gateway.yaml.example`, and it ships in the `examples/gateway/gcp` directory of the anthropics/claude-code GitHub repository, whose files are a working example to adapt and not a supported production deployment.